A finance partner assigned to an engineering department is reviewing a proposal to have an AI agent watch internal systems. He asks whether it has to run around the clock, or whether something cheaper would be enough.

Carvana's experience with Claude Tag, Anthropic's AI agent for Slack, speaks to that question. Some Carvana teams schedule it to check pipelines and feature flags once an hour, find problems, and begin the follow-up. Alex Devkar, SVP of Engineering and Analytics at Carvana, said this hourly approach costs less than continuous monitoring. He named a second benefit as well: it helps engineers stay focused on higher-priority work. Both points are Devkar's claims about Carvana's own setup, reported in Anthropic's case study of the company.